Around 20 minutes is the average time that Anthropic's testing found for one of its multi-agent pull request reviews. The amount of work behind a review is not fixed: trivial changes receive only a lightweight pass, and more agents are assigned to read large or complex changes more deeply. Both the average and the scaling describe Code Review, a Claude Code feature.